The `properties` keyword of an object schema names the keys that Claude structured outputs may produce. The Claude API accepts an object whose `properties` is empty or left out entirely, but the only value Claude can return for such an object is `{}`. This schema is valid yet always yields an empty object:

```json
{
  "type": "object",
  "properties": {},
  "additionalProperties": false
}
```